**Auditable moderation verdicts from a rule engine**

A content decision can be made auditable by keeping the model out of the final verdict. In this design the written policy is turned into deterministic rules expressed in JSON, text and images are reduced to typed fields, and a rule engine issues the verdict without making any model call. An August 2026 recipe in the Claude Cookbook builds that pipeline, and its title is "Content policy enforcement with Claude."